A genealogy site's developer checked one Kubernetes resource type, saw nothing old, and concluded that the record-matching agents are ready for the next Google Kubernetes Engine (GKE) upgrade. The check was incomplete.

Self-hosted Claude Managed Agents sandboxes on GKE must migrate when the Agent Sandbox `v1alpha1` API is still in use, because GKE's automatic upgrades replace it with `v1beta1`. The cluster-side check covers four custom resource definitions (CRDs) and prints the stored versions of each:

```bash
kubectl get crd sandboxes.agents.x-k8s.io -o jsonpath='{.status.storedVersions}'
kubectl get crd sandboxclaims.extensions.agents.x-k8s.io -o jsonpath='{.status.storedVersions}'
kubectl get crd sandboxtemplates.extensions.agents.x-k8s.io -o jsonpath='{.status.storedVersions}'
kubectl get crd sandboxwarmpools.extensions.agents.x-k8s.io -o jsonpath='{.status.storedVersions}'
```

Only the first name lacks the `.extensions` part. Seeing `v1alpha1` in the output means a migration is needed. A clean result settles the cluster side alone, since each environment's install of the sandbox chart has its own check through its Helm manifest.